To save effort, a developer of an inventory app copies the `state` from Claude's incoming request into the outgoing redirect that asks who the user is.

Signing in with Claude (beta) involves two separate requests, and that shortcut mixes them. Claude's request arrives at the connector's authorization server, which saves it in the browser session under a new random value. The server's own sign-in request goes to `auth.claude.com` and is built this way:

* The redirect URI is the one that points to the connector's authorization server.
* `state` is the random value under which Claude's request was saved.
* The `nonce` and code verifier are stored under that same random value.
* No value from Claude's request is reused.

When the person returns, the server's `state` locates Claude's saved request.